**Sending `type: "system.message"` through SendEvents**

`type: "system.message"` marks an event that appends system-level context to a Claude Managed Agents (beta) session. It goes in the `events` array of a SendEvents request, using the same envelope as `user.message`. The context applies to this turn and to later ones. Model support is required, and only the agent's primary model is checked for it; Claude Sonnet 5, for instance, lacks support.

```json
{
  "events": [
    {
      "type": "system.message",
      "content": [{ "type": "text", "text": "Write all further summaries in French." }]
    }
  ]
}
```